**One slow turn in a long chat**

A help desk lead named Ruth hears the same complaint from her agents: Claude's replies are quick for most of a long session, and then a single reply takes far longer. Her developer set the history to be condensed automatically at a token count.

That pause matches threshold compaction on the Claude API (beta `compact-2026-01-12`), where the request crossing the threshold writes the summary before answering. Background compaction avoids it by fetching the summary through a separate on-demand request (beta `compact-2026-09-04`) that no turn waits for.

The Claude Cookbook's latency optimization demo, published November 2, 2026, measured the gap on ten insurance claims in one conversation. Compacting at a 50K-token threshold left one turn waiting 21.4 seconds. In the background, the longest wait was 4.9 seconds, close to the 5.4 seconds seen with no compaction. Latency varies with service conditions, so Ruth's numbers may differ.